With a dozen agents handling claims intake for a bicycle insurer, the on-call engineer worries that a review will produce a long, unsorted list. She has already opened a spreadsheet to rank the results by hand, while the screen still says that work is in progress.

Risk detection in self-hosted Claude Managed Agents does the ordering itself. The **Risk detection** page in the console on your server shows **Check running** until the check ends, which can take several minutes, so a wait of that length is expected. Afterward, the page has one row for each risk and agent, and high risk comes first.

She can close the spreadsheet, wait for **Check running** to go away, and work down from the top row. If the page shows an error, risk detection troubleshooting is the place to look.